Finding an entry for a feature in a Claude model's metadata does not prove that the model has the feature. In the Claude Models API record for Claude Opus 4.8, the `enabled` thinking type is present and marked false. The answer lives at the leaf of the nested `capabilities` structure, in a flag called `supported`, and that applies to `image_input`, `structured_outputs`, `thinking`, `effort` and `context_management` alike. An excerpt of that model's `capabilities` JSON:

```json
{
  "structured_outputs": {"supported": true},
  "thinking": {"supported": true, "types": {"enabled": {"supported": false}, "adaptive": {"supported": true}}}
}
```